**Use case triage hits a regulatory trigger. Then what?**

A gap analysis follows, and it is a narrow one. Use case triage is one of the workflows in the ai-governance-legal plugin of Anthropic's claude-for-legal repository, alongside impact assessments, vendor AI review and regulation-to-policy gap analysis. When a newly triaged use case hits a regulatory trigger, the plugin's reg-gap-analysis skill takes it as input, and the gap analysis runs on the specific requirement for that use case type. The reg-gap-analysis skill is the one that compares a requirement with what the team currently does and produces a gap list with a remediation plan.